Right after saving a change to his organization's settings through the Claude API, Rashid saw Access Transparency reported as off, although it had been on that morning. He manages infrastructure for an online furniture shop and was about to post an alarm in the team chat.

The reply to an update of Compliance Settings can mislead here. `access_transparency` is the read-only field that shows whether Access Transparency is on for the organization. If that status can't be read, an update still saves but reports `disabled` whatever the real status. A get request behaves differently and returns an error in that case.

Rashid should fetch the settings again with the beta header that the field requires:

```bash
curl https://api.anthropic.com/v1/organizations/compliance_settings \
    -H 'anthropic-version: 2026-10-21' \
    -H 'anthropic-beta: efs-2026-10-01' \
    -H "Authorization: Bearer $ANTHROPIC_API_KEY"
```

The field also appears only when Access Transparency is available to the organization.